Which agentic capabilities can an enterprise deploy, which are not yet ready, and which controls count once a system is able to act by itself? Anthropic groups these three questions under the tradeoff between capability and risk, which it places at the center of every agentic AI approval decision. How Anthropic Deputy CISO Jason Clinton weighs that tradeoff is covered in the on-demand webinar "Secure the Advantage: A CISO's Guide to Agentic AI".